Setting up an Enterprise Frontier Safeguards (beta) bucket on Google Cloud Storage through the Admin API still involves a visit to the Claude Console. The Admin API handles the first step, registration, and the last step, activation. Between them the bucket has to be created, and the file that creates it comes from the Console, where an Organization Admin gets it. That setup file is a Terraform file, and Terraform is also how the bucket gets created if you use only the Claude Console.